**Q: I just created a user profile for a customer who wants ZDR. Generate the link and email it right away?**

A: Send something else first. On Claude Platform, give the end customer Anthropic's guide "Apply from a vendor's link" so they can collect what the zero data retention (ZDR) application asks for. Create the enrollment link for their user profile when they're ready. Also confirm that the customer should get a link at all. Refer only end customers who need ZDR and are likely to qualify: an established company Anthropic can verify from public records, with a direct agreement with you, using your product for its own internal business use.